Claude has edited files in `apps/web/`, yet the skills in `apps/web/.claude/skills/` still haven't appeared in your Claude Code session. Normally that work would load them. Two fixes are available: launch Claude Code from `apps/web/`, or move the session there:

```text
/cd apps/web
```

One cause of this behavior is the sandbox, which blocks such loading of nested skills while it is enabled and until a restart once it has been disabled.